**Q: What happens after I attach a user profile to a Claude API workspace? Can I undo it later?**

It can't be undone. Once `user_profile_id` is set with Update Workspace (`POST /v1/organizations/workspaces/{workspace_id}`, beta organization API), it can't be replaced or removed. Sending the same ID again changes nothing.

```json
{"user_profile_id": "<user profile ID>"}
```

From then on, every inference request through that Workspace must name this user profile. The API rejects a request that names no profile or a different one, so have your callers ready before attaching it. The profile itself can't be deleted until every Workspace that has it is archived.

The default Workspace can't have a user profile, and neither can it be set on a Workspace whose External Key isn't bound to that profile.